Marcus builds scheduling software for large employers. One customer signs employees in through Okta and another uses Entra, and both want his AI integration to work with the login system that they already run. He would rather not write special handling for each.

The auth hardening in MCP 2026-07-28 is aimed at this problem. MCP, the Model Context Protocol, connects AI agents to applications, and this spec release went live on July 28, 2026. In it, authorization aligns with production OAuth 2.0 and OIDC deployments. Because of that alignment, MCP servers connect to enterprise identity systems like Entra or Okta without workarounds.

For Marcus, the route Anthropic suggested is to explore the spec and SDKs. At the time of the announcement, Anthropic said support for the release was rolling out across Claude products soon.